Scroll is the computer use action that Claude calls to move through content on a desktop. It takes a direction, which can be up, down, left, or right, along with a specified amount. Scrolling reliability is a known limitation of the computer use tool, because the action doesn't take effect in some applications. In those applications, keyboard alternatives such as Page Down can help.